**Sorry if this is basic: after we restored our self-hosted Claude Managed Agents deployment, agents are still hitting the tickets MCP server, but the `wag` credential isn't in the vault anymore. How is that possible?**

A restore can remove a `wag` credential, and losing it doesn't end the calls. That credential is the vault entry that gives an agent access through workload authorization grants (beta), where your server gets an OAuth access token for the agent. Once it's gone, sessions call the same MCP server with another credential or with none.

The same fallback happens to running sessions if someone deletes or archives the credential or its vault. To be ready for this, save the API's record of each active `wag` credential before a rollback, so that you can replace missing ones on a release with grants.